The Trussi AI plugin, listed in the Claude marketplace, lets users ask Claude to find and open projects and customers stored in their Trussi roofing CRM (customer relationship management system). According to the listing, the records come with full job detail: status, quotes, files and measurements. Users can also ask Claude to check their sales pipeline, their dashboard and their leaderboard.